The most common kind of join mismatch by volume says nothing about how a plant is run: one part appears as `4471B` in one place, `4471_B` in another and `PN-4471-B` in a third. A match turns up within rungs 1–3 of the key normalization ladder, and the remedy is to normalize punctuation and case while showing the normalization that was applied. Anthropic's Claude for Manufacturing plugin labels this Class 2, format drift, in its `data-consolidate` skill.